**Design note: sandbox boundaries when Claude Code has two sets of settings**

Claude Code can run Bash commands in a sandbox that limits their network and file access. When a developer is signed in to an Enterprise Admin Console organization on a computer that also has managed settings, both sets shape that boundary.

**Whether the sandbox is on.** `sandbox.enabled` is a switch that only restricts, so the stricter of the two values wins. `permissions.disableBypassPermissionsMode` and `allowManagedHooksOnly` follow the same rule.

**Proxying.** A design that routes sandboxed traffic through a company proxy doesn't carry over. Claude Code disregards `sandbox.network.httpProxyPort` and `sandbox.network.socksProxyPort` in the computer's managed settings, and the console offers no way to set them. The way to limit destinations is **Allowed egress hosts** on the console's **Capabilities** page. That list works on macOS, Linux, and WSL2. It doesn't limit Bash commands on native Windows or where the sandbox can't start.

**Reachable hosts.** The console's list is not the whole set. Hosts in the computer's `sandbox.network.allowedDomains`, and hosts named in its `WebFetch(domain:…)` allow rules, remain reachable from sandboxed commands. An admin blocks one by adding it to `sandbox.network.deniedDomains` in the console's JSON.

**Readable paths.** The computer's `sandbox.filesystem.allowRead` list survives sign-in, and a denial in the console settings doesn't override it: sandboxed commands can still read those paths. Linux has a second exception. If the computer has an `Edit` allow rule, and the console's `sandbox.filesystem.denyRead` names that rule's folder or a folder containing it, sandboxed commands can read the rule's folder anyway.